One environment variable holds the model name for a parking-permit help bot. It was set to `claude-opus-5-6` on the Claude API, and the developer now wants to copy it unchanged into a second installation on Amazon Bedrock.

That copy needs a different value. Among the listed platforms, Amazon Bedrock is the only one whose Claude Opus 5.6 ID isn't `claude-opus-5-6`. On the `bedrock-runtime` endpoint, which serves the `InvokeModel` and `Converse` APIs, the ID is:

```text
global.anthropic.claude-opus-5-6
```

The leading `global` has a meaning: it allows AWS to route the requests worldwide. Keeping requests inside one geography requires that geography's prefix instead. Claude Opus 5.6 might not accept every such prefix, so a developer who wants one should check which prefixes the model takes before switching over.